**Q: I put the Claude widget on my Android home screen, but it doesn't fit my layout. I assume it's one fixed size and I just have to live with it?**

It isn't fixed. After you place the Claude Android widget on the home screen, you can change its size by dragging its edges. Resizing is an optional last step in adding the widget, so you can leave it as it landed or adjust it to suit the space around your other icons. The full sequence is to touch and hold an empty area, tap "Widgets", tap "Claude", drag and release the widget, and then pull the edges if you want. The widget requires Android 8.0 Oreo or above.